**The Zoom plugin's rest-api skill has both an examples folder and a Virtual Agent reference file. Which one should I trust for endpoint paths?**

Trust the reference file for paths. In the Zoom plugin for Claude, a partner-built plugin in anthropics/knowledge-work-plugins, the file `skills/rest-api/references/virtual-agent.md` is meant for endpoint discovery and inventory for the Zoom Virtual Agent API. Its methods and paths are generated from the official Zoom API Hub OpenAPI document. The skill's `examples/` folder has a different job: it is for orchestration patterns, and the reference says plainly that it is not the canonical source of path names. If a path in an example differs from the one in the reference table, use the reference.